Parents type two lines into a bedtime-story app and get back several pages. Its developer trimmed the instructions in the prompt to save money, and the bill barely moved.

Output is the expensive side. For every Claude model in Anthropic's price list, an output token costs five times as much as a base input token. In USD per million tokens (MTok):

| Model | Base input | Output |
| :-- | :-- | :-- |
| Claude Fable 5.2 | $8 | $40 |
| Claude Opus 5.6 | $4 | $20 |
| Claude Sonnet 5.6 | $2 | $10 |
| Claude Haiku 4.5 | $1 | $5 |

Suppose the app uses 1 million input and 4 million output tokens on Claude Sonnet 5.6. Input costs $2 and output costs $40. Removing 1,000 tokens from a story saves as much as removing 5,000 base input tokens, and the ratio stays the same on any other listed model.